A data analyst has tried passing small scripting chores to a second AI assistant before, and it went badly. The assistant lacked half the background, edited files he was still working on, ran silently for a long stretch, and left him to dig for whatever it had produced. He wants a handoff that addresses each of those problems.

The Delegating to Agents plugin in the Claude marketplace includes a single skill, named delegating-to-agents, and its description matches his complaints. The skill hands bounded work to another AI agent CLI or TUI (a command-line or text-based terminal interface), such as Codex or Hermes, with four things: a complete brief, an isolated workspace, progress updates that he can watch, and results reported back up the chain. The listing's "What's included" area shows that skill as the plugin's one item.